Tomás contributes to two projects, one on Bitbucket's public service and one on his company's own GitLab server. When he had Claude Code open a pull request on each, only the company server brought up a question about sending his sign-in, and he wondered whether the other prompt had failed.

Nothing failed. Claude Code's `/ship` and `/steward` commands, which get a pull request ready to merge, work through the host's web API on GitLab, Bitbucket, and Azure DevOps. The sign-in goes to gitlab.com, api.bitbucket.org, dev.azure.com, or your self-hosted server. Claude Code asks first only when the destination is a self-hosted server. For the three public addresses it sends the sign-in without asking, so Tomás should expect no confirmation on Bitbucket. These hosts need Claude Code v2.1.348 or later.